**The `tool_result` block**

A `tool_result` block in the Claude Compliance API's Get chat messages response holds what a tool invocation returned. `tool_use_id` is the ID of the `tool_use` block it responds to, and `is_error` is true when the tool reported an error. Its `content` array contains only text items. Generated files are surfaced through the message's `generated_files` list, and other non-text item types, including images and links, are omitted.